**Admin here. How do I force a confirmation on every file deletion through Claude Desktop's local Microsoft 365 connector, whatever mode the user is in?**

Set the tool to `"ask"` in `toolPolicy`, the per-tool approval setting in the connector's `managedMcpServers` entry. Claude then asks before every call to that write tool, in every mode, which includes Auto mode and bypass permissions mode.

```json
{
  "toolPolicy": {
    "sharepoint_delete_item": "ask"
  }
}
```

Do this before devices update, because Claude Desktop 20.12914.0 or later lets users approve most write tools for more than one call. Leave out any tool that you block with `"*"` or a wildcard, since `"ask"` under a tool's exact name overrides that `"blocked"` setting.